Tabletop players keep a rules companion open for a whole evening. It runs on Claude Fable 5.2 through the Claude API and pulls spell and monster data from a remote tool server. When the server's maintainer ships a new tool mid-session, the players' next message fails with a 400.

The companion uses the MCP connector, the beta feature that lets Claude call tools on a remote MCP server. On Claude Opus 5.6, Claude Sonnet 5.6, Claude Fable 5.2 and Claude Mythos 5.2, a change to a server's tools counts as a history edit, so the following request can return a 400.

The remedy is to pin the tool list. Send beta `mcp-client-2026-09-15` instead of `mcp-client-2025-11-20`, on every request, and pass each assistant message back unchanged, including its `mcp_tool_listing` blocks. That beta is offered on the Claude API and on Claude Models on Google Cloud (Anthropic managed).